Which model IDs can go in the dropdown? A no-code automation builder lets customers choose a Claude model, and its workflows break if function arguments stray from their schema. The developer wants to offer only models that can enforce it.

The enforcement is strict tool use (`"strict": true` on a tool definition), a stable Claude API feature whose guarantee holds when the stop reason is `tool_use`. These models support it:

* Fable: `claude-fable-5-2`, `claude-fable-5-1`, `claude-fable-5`
* Mythos: `claude-mythos-5-2`, `claude-mythos-5-1`, `claude-mythos-5`, `claude-mythos-preview`
* Opus: `claude-opus-5-6`, `claude-opus-5-5`, `claude-opus-5`, `claude-opus-4-8`, `claude-opus-4-7`, `claude-opus-4-6`, `claude-opus-4-5-20251101`
* Sonnet: `claude-sonnet-5-6`, `claude-sonnet-5-5`, `claude-sonnet-5`, `claude-sonnet-4-6`
* Haiku: `claude-haiku-5-5`, `claude-haiku-4-5-20251001`

The developer fills the dropdown from these twenty IDs. Claude 5.5 and earlier models have separate structured outputs guidance, which is worth reading for customers who pick them.